SIGTERM and SIGINT reach a self-hosted Claude Managed Agents (beta) worker differently depending on how it is built. With the `ant` CLI there is nothing to configure: on either signal it cancels any tool call in flight, posts that call's error result, and marks the work item `stopped`. The SDK's `EnvironmentWorker` registers no handlers for signals, so an SDK worker running as its own process needs a signal handler in your code that cancels it.